Error text changes without notice, which is why SDK code must never distinguish one failure from another by matching on the message. Two further limits cover what the library emits. Secrets stay out of three places: errors, logs, and debug output. Library code also never writes to stdout. All of these are client library rules recorded in the `CLAUDE.md` contributor guide of anthropic-sdk-typescript, the repository of Anthropic's TypeScript SDK.